**Decision guide: picking results from a measured Claude API latency search**

By the end of a measured latency search, a Claude API workload has been run on its eval under many candidates. Each candidate is a configuration (a model, effort and thinking setting) together with the combination of other changes that it carries. The questions below lead from that table to a recommendation.

**Is the candidate eligible?** It has to pass three tests: it clears the quality bar, it holds any limit placed on the second wait (a wait tracked besides the one being optimized), and it sits within the cost limit per task.

**Which eligible candidate is fastest at today's cost?** Look only at those that cost no more per task than the baseline, the current setup, and take the fastest on the chosen wait. This first result shows what the changes give with no money added.

**Which is fastest among all eligible candidates?** This is the second result. Placed beside the first, the gap between them is what the extra dollars buy.

**Are the two results the same configuration?** They always are when the cost limit per task is no higher than today's cost, since no eligible candidate can then cost more than the baseline. Whenever one configuration fills both places, the report says so.

**What goes with each result?** List its tied set, meaning the configurations that tie with it. Where the user gave a latency target, state for each result whether it meets that target.

**Who chooses?** The report recommends one result and says what would change that choice. The user decides and may pick another configuration altogether.